**"Always allow" permission rules in Claude Code and git worktrees**

"Always allow" permission rules record an approval so that Claude Code does not have to ask for it again. Claude Code 2.1.211, released July 15, 2026, changed where these rules were saved: they went to the repository root. As a result, an approval granted while working inside a git worktree, which is an additional checkout of the same repository, persisted across sessions and across worktrees.